`inference.credentials.renew_before` (`CMA_INFERENCE__CREDENTIALS__RENEW_BEFORE`) sets how early a self-hosted Claude Managed Agents server replaces a short-lived model gateway token. It applies with `inference.provider: gateway` and `inference.credentials.supplier: oauth_exchange`, and its default is `90s`. That long before a cached token expires, the server stops using it and obtains another for the next model call. Keep the value lower than your tokens' lifetime, because the server refuses any token valid for less than this value.